Oluwaseun coordinates a research group and wants the lab's agent on Amazon Bedrock to have tools for reading, searching and writing memory. He asks what he has to declare in Terraform.

The Anthropic Terraform provider, in public beta, supports a memory toolset in the `anthropic_beta_bedrock_agent` resource, a Managed Agents agent on Amazon Bedrock. The toolset is `tools.memory_toolset_20261030`, and it has two attributes, both optional. `default_config` is the default configuration applied to all tools in the set. `configs` is a list of per-tool configuration overrides, and a null value is treated as an empty array, which means no overrides.

```terraform
tools = [{
  memory_toolset_20261030 = {
    default_config = { enabled = true }
    configs        = [{ name = "memory_delete", enabled = false }]
  }
}]
```

Here every memory tool is enabled through the shared default, while `memory_delete` is disabled through its own entry.